**Predicting the size Claude scales an image to**

Images over a model's limits are scaled down before Claude sees them. High-resolution-tier models such as `claude-fable-5` and `claude-sonnet-5` allow 2576 pixels per side and 4784 visual tokens, where one token covers a 28×28-pixel patch. Standard-tier models allow 1568 of each. To predict the outcome, test whether the image fits, keep its dimensions if so, and otherwise binary-search the long edge for the biggest size with the same aspect ratio. The Claude Cookbook zoom tool recipe (November 22, 2025) does this in its Python function `resized_size()`, whose opening check looks like this:

```python
def count_image_tokens(width: int, height: int) -> int:
    return math.ceil(width / 28) * math.ceil(height / 28)

def fits(w: int, h: int) -> bool:
    return (
        math.ceil(w / 28) * 28 <= max_edge
        and math.ceil(h / 28) * 28 <= max_edge
        and count_image_tokens(w, h) <= max_tokens
    )

if fits(width, height):
    return (width, height)
```